Refusals and fallback pricing is the set of Claude Platform rules that says which declined requests are billed and what a retry on another model adds. It is stable on each of these platforms:

- Claude API
- Amazon Bedrock
- Amazon Bedrock (bedrock-runtime)
- Claude Platform on AWS
- Claude Models on Google Cloud (Anthropic managed)
- Claude Models on Google Cloud (Google managed)
- Microsoft Foundry